A team that runs Claude on Microsoft Foundry and wants tools from a remote Model Context Protocol (MCP) server has one listed API to build on: the Messages API, with any model. Declaring the server on an agent through Managed Agents is not a listed option for this feature on Foundry. The feature in question is the MCP connector, which Foundry provides in beta.